**Need a test fixture: what does the event look like when `auto` refuses a bash call?**

Here is a Claude Managed Agents `agent.tool_use` event for a call denied under the `auto` permission policy, where the server evaluates each call:

```json
{
  "type": "agent.tool_use",
  "id": "sevt_01pqr...",
  "name": "bash",
  "input": { "command": "rm -rf /workspace/reports" },
  "evaluated_permission": "deny",
  "evaluation": {
    "type": "auto",
    "evaluated_permission": { "type": "deny", "reason_code": "high_risk" }
  },
  "processed_at": "2026-03-25T14:05:12Z"
}
```

The top-level `evaluated_permission` is the outcome of the permission check, and `evaluation.type` names the policy behind it. The reason code `high_risk` means that the server evaluated the call as high-risk and denied it, so the command did not run. The agent receives an error tool result, the session keeps running, and your client cannot override the denial.